While debugging a deployment helper bot written in Go, a developer adds a line that prints every block of every Claude response to the application log. He also considers showing users a "conversation so far" panel filled from the recap that arrives in long sessions.

That recap comes from compaction, a Claude API beta enabled with `compact-2026-01-12`. In the Anthropic Go SDK it appears in `resp.Content` as an `anthropic.BetaCompactionBlock`. The summary inside this block can hold secrets, so an application should neither display it nor log it. Both the print-everything line and the panel break that rule.

His code can note the event without touching the contents:

```go
for _, block := range resp.Content {
    if _, ok := block.AsAny().(anthropic.BetaCompactionBlock); ok {
        fmt.Println("compaction block")
    }
}
```

The response still goes back into the conversation history through `params.Messages = append(params.Messages, resp.ToParam())`.